**How bad is it if our API key slips out instead of the customer's token?**

*I'm new to Claude Platform Linked billing. We give each agent sandbox a per-customer OAuth token. If a stray API key gets used by accident, is the call still confined to that customer?*

No, the confinement is gone. A Linked billing customer's access token can bill only that customer, which is the reason to use it in code you don't fully control, such as a sandbox. Once an API key goes out on the request, the Claude API authenticates with the key, and the one-customer limit doesn't apply.

This can happen when `ANTHROPIC_API_KEY` is set beside the token, for example with the `ant` CLI or an SDK client reading `ANTHROPIC_AUTH_TOKEN`. Unset the key in those processes. Linked billing is part of Claude Platform OAuth, currently in beta.